**Q: My backdrop `Svg` for a Claude Code mod is only 20 tags deep, but it has 300 `<use>` elements and the Desktop app won't draw it. Isn't the depth limit 128?**

It is, but another limit combines depth with links. In the Desktop app, the deepest level of nested tags, counting the root `<svg>` as a level, times the link count can't exceed 4,096. Past that, the `Svg` isn't drawn.

The link count is the total of `<use>`, `<pattern>`, `<mask>`, `<clipPath>`, and `<marker>` elements, capped at the number of `id` attributes. If your `source` has 300 or more `id` attributes, 20 times 300 is 6,000, which is over. With 100 `id` attributes, the count is capped at 100 and the product is 2,000.